**`output_behavior` on dream creation**

`output_behavior` is an option on dream creation that selects where a dream's output goes: it either creates a new memory store or updates the input store in place. The Anthropic Python SDK added it in version 0.122.0 on 2026-08-13. Dreaming itself had gained support earlier, in version 0.117.0 (2026-07-16), which also added support for MCP Tunnels.